Makebox is the connector included in Review Replies for Etsy, a Claude marketplace plugin that helps Etsy sellers answer their reviews in their own voice. The plugin's listing states that Makebox connects to mcp.makebox.ai. It appears under "What's included," alongside the plugin's skills, such as reply-to-reviews and handle-bad-review.